Recall on the eval needs a fresh check whenever the content reaching the model changes. One such case on the Claude API arises when context editing or compaction is excluded and a substitute takes its place, since the substitute alters the model's input. The exclusion comes from a message thread, the feature that lets a conversation's later calls upload only what is new.